**I have an Anthropic API key and a terminal. What's the quickest way to see which Claude models I can call?**

Send a GET request to the List Models endpoint of the Claude API with curl. The command uses two headers, one for the API version and one carrying your key as a bearer token:

```bash
curl https://api.anthropic.com/v1/models \
    -H 'anthropic-version: 2026-10-21' \
    -H "Authorization: Bearer $ANTHROPIC_API_KEY"
```

Set the `ANTHROPIC_API_KEY` environment variable to your key first. The response lists more recently released models first and returns 20 per page by default. Without a `lifecycle[]` filter, it contains `active` and `deprecated` models.